Delete or keep is the choice for a CMA session's Sandbox whose pod has disappeared and whose nonce the dispatcher lost in a restart. Deletion applies when there is neither a recorded handoff nor a stored workspace claim, leaving recreation to the next handoff. Otherwise the Sandbox stays: it is suspended if needed, given a new nonce Secret, and its fetch container is pointed there so the resumed pod starts with the new nonce. If a read fails along the way, the handoff fails too. This keep-and-refresh step is re-arming, done by `cma-dispatcher` from anthropics/anthropic-cli on its direct path.